Both Claude Opus 4.1 and Claude Opus 4 are retired models, and they carry the highest rates in Anthropic's pricing table. Per million tokens (MTok), in USD, they cost $15 for base input, $18.75 for 5-minute cache writes, $30 for 1-hour cache writes, $1.50 for cache hits and $75 for output. Retirement has exceptions. Claude Opus 4.1 remains on Bedrock and on Claude Models on Google Cloud (Google managed), while Claude Opus 4 remains on Claude Models on Google Cloud (Google managed).